**`include_metadata=True` in a Pinecone query**

`include_metadata=True` is passed to `index.query` in the Claude Cookbook's Pinecone retrieval-augmented generation recipe, a Python notebook published February 18, 2024. Every match in the response carries a `metadata` dictionary. Its `description` field holds the original product description text, which the recipe attached to each vector when it upserted (uploaded) the vectors to the Pinecone index.

```python
# at upsert time
metadata_batch = [{"description": description} for description in descriptions_batch]
to_upsert = list(zip(ids_batch, embeds, metadata_batch, strict=False))
index.upsert(vectors=to_upsert)

# at query time
results = index.query(vector=question_embed.embeddings, top_k=5, include_metadata=True)
```